Equal scores can hide very unequal bills. On Anthropic's SWE-bench Pro subset, one solved task cost $0.22 USD with one model and $1.19 USD with another, while the solve rates, 92.8% and 92.3%, differed by no more than run-to-run noise. The cheaper model, at about a fifth of the cost, was Claude Opus 5.5 at its default `medium`. The costlier one was Claude Fable 5.1 at its default `high`, measured in a single run. Both largely saturate the subset, and its scores cannot be compared with the public leaderboard.